A plant manager moves the floor from two shifts to three and worries that he will have to hunt through every part of the Claude for Manufacturing plugin to correct the old schedule.

He does not have to. In this plugin, every configurable value has its home in the `onboarding` skill, and no skill hard-codes one. Nine other skills read what onboarding produces. The shift pattern, like the plant's vocabulary, sites and commercial rates, is captured once during onboarding, and the skills that depend on it take it from there instead of carrying their own copy.

To change it, he tells Claude "our shifts changed," one of the phrases that starts onboarding. A reconfigure begins from the existing profile, so the update happens in that single place.